**Matching an older spend-limit message to a gateway version**

The wording of a spend-cap error hints at the version of the Claude apps gateway server that sent it. Text such as `spend limit reached (daily; resets 2026-08-08 00:00 UTC)`, with the period and reset time in parentheses, was the format from v2.1.225 until v2.1.319 replaced it. Servers older than v2.1.225 sent a bare `spend limit reached`, which told the developer neither the period nor the reset time and came without a `retry-after` header.